An engineering lead at a mobile games studio has to tell eight programmers what a proposed code-analysis add-on for Claude Code would actually put on their machines. He wants a concrete list of parts before he recommends it.

For SonarQube Agent Plugins, the Claude marketplace listing names three. The first is a set of namespaced slash commands. The second is a guided skill for setting up the SonarQube CLI, SonarQube's command-line interface. The third is a startup check for CLI wiring. These are the pieces through which the plugin integrates SonarQube code quality and security analysis into Claude Code.

Two of the three concern the SonarQube CLI: the skill guides its setup, and the check looks at its wiring at startup. He can add to his note that MCP server registration and secrets-scanning hooks come separately, since the SonarQube CLI installs them as part of setup.